# Prompt workshop: choosing the final-answer format for a Claude agent

The last instruction in an agent's prompt often says how to present the result, and that instruction has a price. Anthropic measured it with a small agent that triages bug reports, on an earlier Claude model. The model and tools stayed fixed, and each of three formats ran three times. The last column scales the measured cost to a hypothetical 10,000 runs.

| Final-answer instruction | Cost per run | 10,000 runs |
| --- | --- | --- |
| One line | $0.49 USD | $4,900 USD |
| Two lines (the original) | $0.57 USD | $5,700 USD |
| Memo with six headed sections | $1.40 USD | $14,000 USD |

All three formats landed between 78% and 85% correct, and their differences were within run-to-run noise. The memo looked more thorough and cost almost three times the one-line format, with no accuracy gain beyond that noise. Write the instruction for the answer someone will read.

Two pricing mechanics make long answers expensive. Output tokens cost five times as much as input tokens on Claude Haiku 5.5, Claude Sonnet 5.5, Claude Opus 5.5, Claude Fable 5.2, and Claude Fable 5.1. And inside an agent loop, each token the model writes reappears as input on every turn that follows, so a long answer is charged repeatedly.

A one-line format does not justify a one-line `max_tokens`, the parameter that caps a single response. Thinking counts against that cap, and many Claude models think by default, so a tight value can end the response before any text is produced. Charges follow the tokens generated, whatever the cap is. To reduce them further, try lower effort (the setting for how much the model thinks, calls tools, and verifies its work), which usually generates fewer tokens.